`claude-chat-history` is the IndexedDB database in which the Claude for M365 add-in saves conversation transcripts, along with their titles and timestamps, on the user's own device. Its contents are scoped to one user, one organization, and one Office app. Transcripts include whatever document, email, and calendar content Claude read during the conversation. Each saved conversation also records the name, type, and size of every attached file. In Excel, Word, and PowerPoint, it records the document's file path or URL as well.